**How do I run my PHP tools with Claude and print the text replies separately from the tool calls?**

Create a runner with `$client->beta->messages->toolRunner(...)`, walk it with `foreach`, and test each content block with `instanceof`. The tool runner is a beta helper in the Anthropic PHP SDK that executes tools and yields Claude's messages. A `BetaTextBlock` exposes `$block->text`, and a `BetaToolUseBlock` exposes the called tool's name in `$block->name`.

```php
use Anthropic\Beta\Messages\BetaTextBlock;
use Anthropic\Beta\Messages\BetaToolUseBlock;
use Anthropic\Messages\Model;

$runner = $client->beta->messages->toolRunner(
    maxTokens: 1024,
    messages: [['role' => 'user', 'content' => "What's 15 + 27?"]],
    model: Model::CLAUDE_OPUS_5_6,
    tools: [$getWeather, $calculateSum],
);

foreach ($runner as $message) {
    foreach ($message->content as $block) {
        if ($block instanceof BetaTextBlock) {
            echo $block->text, "\n";
        } elseif ($block instanceof BetaToolUseBlock) {
            echo "[Tool call: {$block->name}]\n";
        }
    }
}
```

The model here is Claude Opus 5.6, and `$getWeather` and `$calculateSum` are `BetaRunnableTool` instances.